# How to Build an Invoice PDF from Scratch with pdf-lib

The pdf skill of the research agent in Anthropic's claude-agent-sdk-demos repository includes an advanced reference that describes pdf-lib, released under the MIT License, as a powerful JavaScript library for creating and modifying PDF documents in any JavaScript environment. These steps follow its invoice example, which runs inside an async function.

**Step 1: Import and create.** Import `PDFDocument`, `rgb` and `StandardFonts`, start an empty document, and embed regular and bold Helvetica.

```javascript
import { PDFDocument, rgb, StandardFonts } from 'pdf-lib';
import fs from 'fs';

const pdfDoc = await PDFDocument.create();
const helveticaFont = await pdfDoc.embedFont(StandardFonts.Helvetica);
const helveticaBold = await pdfDoc.embedFont(StandardFonts.HelveticaBold);
```

**Step 2: Add an A4 page.** The size is 595 by 842, and `getSize()` returns the width and height for later positioning.

```javascript
const page = pdfDoc.addPage([595, 842]);
const { width, height } = page.getSize();
```

**Step 3: Draw the title and a header background.** Elements near the top of the page are placed at `height` minus an offset.

```javascript
page.drawText('Invoice #12345', {
    x: 50,
    y: height - 50,
    size: 18,
    font: helveticaBold,
    color: rgb(0.2, 0.2, 0.8)
});

page.drawRectangle({
    x: 40,
    y: height - 100,
    width: width - 80,
    height: 30,
    color: rgb(0.9, 0.9, 0.9)
});
```

**Step 4: Lay out a table.** Loop over the rows and their cells. Each cell moves x right by 120, and each row moves y down by 25.

```javascript
const items = [
    ['Item', 'Qty', 'Price', 'Total'],
    ['Widget', '2', '$50', '$100'],
    ['Gadget', '1', '$75', '$75']
];

let yPos = height - 150;
items.forEach(row => {
    let xPos = 50;
    row.forEach(cell => {
        page.drawText(cell, { x: xPos, y: yPos, size: 12, font: helveticaFont });
        xPos += 120;
    });
    yPos -= 25;
});
```

**Step 5: Save.** Get the bytes with `const pdfBytes = await pdfDoc.save()` and write them with `fs.writeFileSync('created.pdf', pdfBytes)`.